`"disabled"` and `"between_tools"`, the two thinking types that switch thinking off on earlier models, are both refused by Claude Sonnet 5.6. A Messages API request with either one gets status 400 and an `invalid_request_error`. The message quotes whichever type was sent and then states the remedy. For `"disabled"` it reads:

```text
"thinking.type.disabled" is not supported for this model. Use "thinking.type.adaptive" and to minimize thinking, set "output_config.effort" to "low".
```

A request that sends `"between_tools"` sees `"thinking.type.between_tools"` at the start instead, followed by the same advice.